**Must an Anthropic SDK middleware hand back the exact response it received, and forward the exact request it was given?**

Neither is required. A middleware is a function that sits between the SDK and the HTTP client, and it has two opportunities to change things. On the way out, it can inspect the request or replace it. On the way back, it can inspect the response or return a replacement in its place.

In Python, the forwarding step is `call_next(request)`, which passes the request to the next handler and yields that handler's response. Your function then returns either that response or a substitute. A middleware that only prints and passes everything along unchanged is one valid use, but it doesn't mark the limit of the hook.